At a freight company, a shipment-history query sometimes runs for six minutes. On those occasions the developer sees Claude's script ask for the same data again before the first answer was sent.

This is the timeout in programmatic tool calling on the Claude API, where code in a code execution container (version `code_execution_20260120` or later) waits for your tool results. A pending call that gets no result in about 4 minutes raises `TimeoutError` inside the running code. On supported models such as Claude Opus 5.6 (`claude-opus-5-6`), Claude gets the error through `stderr` and typically retries:

```json
{
  "type": "code_execution_result",
  "stdout": "",
  "stderr": "TimeoutError: Calling tool ['query_database'] timed out (no response after 270s).",
  "return_code": 0,
  "content": []
}
```

The `return_code` in this example is 0, so the developer should read `stderr` to spot the timeout.